Before a maintenance window, Hiro wants to pause the notifications that Anthropic sends to his organization's receiving service, and he hopes to do it by editing his Terraform files.

In the Anthropic Terraform provider (public beta), `anthropic_beta_organization_webhook` covers a webhook endpoint, an organization-owned HTTPS URL that receives a signed request for each subscribed event. Its read-only `state` attribute says whether deliveries are sent to the endpoint, and it takes one of two values: "disabled" or "enabled". Terraform does not change `state`, so editing the configuration will not pause anything. Hiro disables the endpoint through the API. The same holds in the other direction: if the API disables an endpoint, enabling it again is also done through the API, and the `disabled_reason` attribute says why it was disabled.